Anthropic's Google Sheets prompting tutorial presents the prompt engineering tutorial in the form of an interactive spreadsheet. It is the lighter-weight version, and it is one of two interactive tutorials, next to the GitHub prompting tutorial, that interactive learners can start with when studying how to prompt Claude. The spreadsheet is available at:

`https://docs.google.com/spreadsheets/d/19jzLgRruG9kjUQNKtCg1ZjdD6l6weA6qRXG5zLIAhC8`